In the `legal-clinic` plugin from Anthropic's anthropics/claude-for-legal repository, the `cold-start-interview` skill has Claude capture the professor's answers on four ethical preconditions: account tier and data terms, client consent and AI disclosure, handling of privileged and confidential material, and heightened confidentiality by practice area. The skill also says what to do when one of them is left unresolved. Claude is to flag the open item in the plugin config and to note that students should not use the plugin on real client matters until it is resolved.